Logs from a genealogy service show its research agent quitting partway through large family trees. One run closes with a list of branches still to trace. Another ends by offering to continue. A third halts when an archive search times out.

Those are the three ways Claude Fable 5.2 sometimes ends a turn early on long, multistep tasks: listing what remains, offering to go on, or stopping at an ordinary obstacle. They occur more often when effort, the setting for how much the model thinks and how many tool calls it makes, is `low` or `medium`.

Anthropic suggests adding persistence text to the system prompt when these stops appear. It begins:

```text
# Finishing work
Please avoid stopping while you still owe work the user asked for. Be persistent and do not stop unless needed.
```

The service should add it for new conversations only and keep its own confirmation step for risky or irreversible actions.